**Q: We've got a couple of new teammates starting, and I'd love to script putting them into the right RBAC Groups with the Claude API instead of doing it one by one. Some of our groups come from our identity provider, though. Which call do I use, and will it work for all of them?**

The call you want is Add RBAC Group Member, one of the Claude API's beta organization endpoints. It adds a User to an RBAC Group:

```
POST /v1/organizations/rbac_groups/{rbac_group_id}/members
```

It won't cover every group you have. Groups that an identity provider provisioned carry the source type `"scim"`, and their membership cannot be modified via the API. Your script should therefore leave the `"scim"` groups out of its POST requests.